**Idle notice (Claude Code cross-session messaging)**

An idle notice is a single notification that Claude can request from another of your Claude Code sessions on the same machine. The watched session sends it back once, when it next goes idle or exits. A session counts as idle when it has finished a turn with nothing queued. The feature belongs to cross-session messaging, which lets Claude pass text from one of your sessions to another, and it suits long tasks whose end you want to hear about. Both sessions must run Claude Code v2.1.236 or later.